Amara administers cloud accounts for an engineering firm that uses Claude Platform on AWS. A friend sent her a command for switching on a pending bucket, but it targets `api.anthropic.com` with a bearer key, and she works with AWS credentials. On Claude Platform on AWS, the beta method Activate External Storage, which verifies a pending bucket in the organization's own cloud account and makes it available, is sent as a SigV4-signed request:

```bash
curl https://aws-external-anthropic.$AWS_REGION.api.aws/v1/organizations/external_storage/$EXTERNAL_STORAGE_ID/activate \
    -X POST \
    -H 'anthropic-version: 2026-10-21' \
    -H 'anthropic-beta: efs-2026-10-01' \
    --aws-sigv4 "aws:amz:$AWS_REGION:aws-external-anthropic" \
    --user "$AWS_ACCESS_KEY_ID:$AWS_SECRET_ACCESS_KEY" \
    -H "x-amz-security-token: $AWS_SESSION_TOKEN" \
    -H "anthropic-workspace-id: $ANTHROPIC_AWS_WORKSPACE_ID"
```

If the storage's `provider_config.type` is `aws`, Amara sets `EXTERNAL_STORAGE_ID` to the bucket ARN, `arn:<partition>:s3:::<bucket_name>`, where `<partition>` is the partition of the bucket's region.